# Briefing: the reference library of the mcp-builder skill

**Subject.** Anthropic's mcp-builder skill, in the anthropics/skills GitHub repository, helps Claude build MCP (Model Context Protocol) servers. It ends with a documentation library that is meant to be loaded as needed during development.

**Loading order.** Core MCP documentation is loaded first, meaning the protocol sitemap and the MCP Best Practices guide. SDK documentation follows during Phase 1/2 (planning and implementation). The language-specific implementation guides belong to Phase 2, and the Evaluation Guide belongs to Phase 4.

**MCP Best Practices.** The skill describes these as universal MCP guidelines. The five listed topics are naming conventions for servers and tools, response formats (JSON vs Markdown), pagination, transport selection (streamable HTTP vs stdio), and standards for security and error handling.

**Python Implementation Guide.** This Python/FastMCP guide contains patterns for initializing a server, example Pydantic models, tool registration with `@mcp.tool`, complete working examples and a quality checklist.

**TypeScript Implementation Guide (SDK v2).** Written for `@modelcontextprotocol/server`, it includes:

- project setup and the server factory
- tool design, including Zod 4 schemas, output formats, pagination and errors
- one complete example that serves stdio and Streamable HTTP, plus bearer auth
- resources, prompts and notifications
- a self-check script that verifies the built server
- a table translating v1 → v2, steps for migrating, and a quality checklist

**TypeScript Implementation Guide (SDK v1).** Projects that already depend on `@modelcontextprotocol/sdk` have this separate, equivalent guide.